Before choosing a specialty, a law student with a chemistry degree asks a mentor why the work of protecting inventions is said to be a special case for AI. Plenty of lawyers already use AI, so what differs here?

One answer appears in the description of "Where code meets court: AI at the legal-technical frontier", a session at Code w/ Claude 2026. It starts from two separate benefits: AI saves lawyers countless hours on research, and AI helps developers reason through complex technical systems.

The description then argues that patent law is unique because it demands both simultaneously. A practitioner has to research across millions of documents while also comprehending the technical intricacies of novel inventions. In the description's view, the lawyer's research task and the developer's technical reasoning task arrive together in the same job.